An engineer at a bicycle-rental company has a draft prompt with a slot for a customer's message, but no real messages at hand to put in it. He wants to see how Claude responds before going further. The test case generation feature in the Anthropic Console, introduced on July 9, 2024, fills that gap: Claude generates the input variables for the prompt, meaning the values that go into its slots. Anthropic's example of such a variable is an inbound customer support message. Once Claude has produced one, the engineer runs the prompt and reads Claude's response. If he later collects a few actual customer messages, he can type those in himself, since test cases can also be entered manually.